**What a `fork_session()` call returns**

Calling `fork_session()` in the Python Claude Agent SDK (v0.1.51+) writes a new transcript file copied from an existing session, and the new session's ID is available as `fork.session_id`. The call accepts the source ID, the project `directory` and a `title`. It doesn't run the agent, so the fork simply sits on disk until you resume it with `query()`.

```python
from claude_agent_sdk import fork_session

DEMO_DIR = "/path/to/project"
fork = fork_session(
    source_id,
    directory=DEMO_DIR,
    title="Worktree CLI names (round 2)",
)
print(f"Fork: {fork.session_id}")
```